Three of the seven init config fields listed for the Zoom Meeting SDK React Native wrapper have no platform marking, unlike the other four, which are tagged Android or iOS. Each of these three can be omitted. As the Zoom plugin's Wrapper API Reference in Anthropic's knowledge-work-plugins repository gives them, the unmarked ones are a boolean called `enableLog` and two strings called `domain` and `jwtToken`.

```ts
enableLog?: boolean
domain?: string
jwtToken?: string
```